Promotion to Core, under SEP-3392 (Final, created 2026-09-25), moves a Model Context Protocol (MCP) extension into the core specification. It requires a Standards Track SEP, and it can start from either Beta or Stable. Once promoted, the extension's location is `specification/archived/<name>` inside its `ext-<area>` repository. From then on, protocol changes and implementer expectations are those of the core specification, and the Core Maintainers approve changes. Requirements changed after finalization appear in the current MCP specification and its changelog.